A recruiting app syncs customer records from Claude Platform every hour and skips any whose last-modified timestamp hasn't moved. A week later the team learns that Anthropic restricted one employer's account and the sync never flagged it.

The shortcut is the problem. These records are user profiles, and the timestamp is `updated_at`. Changes to `enforcement_status` (the one-value summary of open restrictions and bans) and `enforcement_actions` (the list of them) don't reliably update it.

The sync should compare the two enforcement fields themselves. List user profiles at regular intervals with `enforcement_status[]=restricted` and `enforcement_status[]=banned`, request pages until `next_page` is `null`, and check both fields against the values saved last time. A profile that drops out of the list either shows no open action or was deleted. Anthropic sends no webhook events for these changes.